Yuki, a doctoral student in history, already has an installed skill called `research-helper` and wants it improved. She wonders whether the revised version should get a new label to show it is newer.

The skill-creator skill in Anthropic's anthropics/claude-plugins-official repository says to preserve the original name when updating an existing skill. Claude notes two things, the skill's directory name and the `name` field in its SKILL.md frontmatter, and uses both unchanged. The skill's own example matches Yuki's case: if the installed skill is `research-helper`, the output is `research-helper.skill`, not `research-helper-v2`.

This rule appears in the Claude.ai instructions, and the Cowork instructions tell Claude to follow the same update guidance. It applies whenever the user is asking to update a skill rather than create a new one.